Switching back to your everyday profile after an admin session in the `ant` CLI for the Claude API changes which stored sign-in is active and deletes nothing. The credential of the profile that you signed in under is still on disk. Decide whether the next admin session will use it. If it won't, have its tokens revoked on the server and the credential removed with one command, `ant auth logout --profile`, given that profile's name (here `admin`).

```bash
ant profile activate default   # the admin credential remains
ant auth logout --profile admin
```